**Q: What goes in a client tool definition for the Claude API? Can I skip the description?**

Each entry in the `tools` array has a `name`, a `description` and an `input_schema`. The description is optional but strongly recommended. `input_schema` is a JSON schema for the shape of the `input` that the model produces in its `tool_use` output content blocks.

```json
{
  "name": "get_stock_price",
  "description": "Get the current stock price for a given ticker symbol.",
  "input_schema": {
    "type": "object",
    "properties": {
      "ticker": {
        "type": "string",
        "description": "The stock ticker symbol, e.g. AAPL for Apple Inc."
      }
    },
    "required": ["ticker"]
  }
}
```

With this definition, a `tool_use` block might carry `"input": { "ticker": "^GSPC" }`.